**Q: Steps to run the Claude in Office Python bootstrap server against my actual Entra tenant?**

There are four steps for the reference server in `claude-for-msft-365-install/examples/python-bootstrap` of anthropics/financial-services. Install the dependencies, look up your tenant ID with the `get_tenant_id.py` helper, export that GUID as `TENANT_ID`, and start the app.

```bash
pip install -r requirements.txt
# Find your tenant ID:
python get_tenant_id.py you@yourcompany.com
export TENANT_ID=<your-tenant-guid>
python app.py
```

Pass your own company email address in place of `you@yourcompany.com`, and replace `<your-tenant-guid>` with the tenant ID you found. The running app is a FastAPI `/bootstrap` endpoint that validates the caller's Entra ID token and returns per-employee `skills` and `mcp_servers`.